**Q: Experienced Java dev here. What's the idiomatic shape for consuming Claude batch output? Is it a `List`?**

It's a stream, opened in try-with-resources. For the Message Batches API, the Java SDK's `resultsStreaming(batch.id())` returns a `StreamResponse<MessageBatchIndividualResponse>`, and its `stream()` method yields one response per request:

```java
try (StreamResponse<MessageBatchIndividualResponse> results =
        client.messages().batches().resultsStreaming(batch.id())) {
    results.stream().forEach(response -> {
        System.out.println("Result for " + response.customId());
    });
}
```

Run this after the batch has ended, meaning its processing status equals `MessageBatch.ProcessingStatus.ENDED`. Inside the lambda, `response.result()` tells you how the request turned out, and `response.customId()` tells you which request it was, since results arrive in any order.